**Q: What do I have to write so my app hears about authentication events from the Zoom Windows Meeting SDK?**

You write a listener class deriving from `IAuthServiceEvent`. The Windows example in the Zoom plugin for Claude, from Anthropic's knowledge-work-plugins repository, declares `class MyAuthListener : public IAuthServiceEvent` and overrides these methods:

- `onAuthenticationReturn(AuthResult ret)`, which receives the authentication result
- `onLoginReturnWithReason`, left empty because it is not used for JWT (JSON Web Token) auth
- `onLogout`
- `onZoomIdentityExpired`
- `onZoomAuthIdentityExpired`
- `onNotificationServiceStatus`, wrapped in `#if defined(WIN32)`

In the example, the last four only print a log message. The listener is attached to the auth service, held in the `IAuthService` pointer `g_authService`:

```cpp
err = g_authService->SetEvent(new MyAuthListener());
```